**When is `content` null on a Bedrock memory version?**

There are three cases. In Managed Agents memory stores on Amazon Bedrock (beta), `content` holds the memory's UTF-8 text as it stood at that version. It is `null` when:

1. The request uses `view=basic`, the view that omits content and the default on list operations.
2. The version's `operation` is `deleted`.
3. The version has been redacted.

Only the first case depends on your request: passing `view=full` to List Memory Versions fills in the text, with at most 20 versions per page. To tell the other two apart, check whether `operation` is `deleted` and whether `redacted_at` holds a time.